Chris Whyde, Senior Vice President of Engineering and Data Science at Lonely Planet, explained the travel information company's choice of model in Anthropic's August 23, 2023 announcement of Claude 2 on Amazon Bedrock. Whyde said: "We've turned to Claude 2 on Amazon Bedrock to integrate generative AI in a scalable, reliable, and secure way, making it easier than ever for our customers to access our world-class travel content when and how they want."